Reviewing a diagnosis, a maintenance data analyst notices that several quoted technician comments are word for word the same. He wants to know whether anyone really wrote them, and whether a second run would quote the same ones.

A CMMS, the system that holds maintenance work orders, lets technicians pick a stock close-out phrase, and many do. For that reason the breakdown-diagnosis skill in Claude for Manufacturing tells Claude to check for templates before citing any note. Claude groups the notes by exact text and counts the makes and models each group spans. If the record has no model column, Claude takes the model from the asset name and says so. The grouping is done in code and printed, which keeps the cited set the same on every run over the same data.